**Q: How does the Cookbook's Slack data bot know which conversation a thread reply belongs to, and is that part ready for production as written?**

The Claude Cookbook Slack data analyst bot (Python) keeps a dictionary from `thread_ts`, the value that identifies a Slack thread, to the ID of a Claude Managed Agents session:

```python
thread_sessions: dict[str, str] = {}
```

After creating a session, the bot records it with `thread_sessions[thread_ts] = session.id`. Follow-up replies therefore land in the same session, and sessions stay open to accept them.

Two things should change for production. First, persist the mapping, because a plain dictionary lives only in the running process's memory. Second, archive sessions when their threads go stale, since the example leaves them open for replies.